**I'm running several agents on one project and want each one's assignment written down somewhere. Does plugin-dev have a pattern for this?**

It does. The plugin-settings skill's examples include an agent state file template, `.claude/multi-agent-swarm.local.md`. The YAML frontmatter stores the agent's state:

```markdown
---
agent_name: database-implementation
task_number: 4.2
pr_number: 5678
coordinator_session: team-leader
enabled: true
dependencies: ["Task 3.5", "Task 4.1"]
additional_instructions: "Use PostgreSQL, not MySQL"
---
```

Below that, the markdown body carries the task assignment itself, titled "Task Assignment: Database Schema Implementation" in the sample. It is divided into Requirements (for example, create migration files), Success Criteria (for example, all tests pass) and Coordination, which lists the tasks it depends on and says to report status to coordinator session 'team-leader'.